Gainsight (Staircase AI), a plugin in the Claude marketplace that brings live customer intelligence from Gainsight's Staircase AI into Claude, has two tools named in its listing. Under the heading "Tools," they appear in this order:

```
staircase_query
staircase_fetch_evidence
```

Both identifiers begin with the prefix `staircase_`, matching the Staircase AI product name.